Anthropic's Enterprise AI Transformation Guide for Life Sciences says a good AI governance framework enables innovation while managing risk, through policies that balance protection with productivity. It names four key components: access controls, usage guidelines, quality standards and compliance protocols. On timing, the guide argues that "the earlier you prioritize governance, the more durable your AI program will be."